# Glossary: the identifiers in `anthropic_beta_memories`

`anthropic_beta_memories` is a data source of the Anthropic Terraform provider (`anthropics/anthropic`, in public beta) that lists the memories in a memory store. Three kinds of prefixed ID and one path appear in its schema, and each answers a different question.

**`memory_store_id` (`memstore_...`).** This ID says which store to list. It is the only argument that the data source requires, and it also appears on each returned item to show the store that the memory belongs to.

**`id` (`mem_...`).** Every memory has this unique ID. Retrieving, updating and deleting a memory are all done by passing it. A change to the memory's path leaves it untouched.

**`memory_version_id` (`memver_...`).** A memory's current content is held by a memory version, and this attribute names that version. Versions carry no marker saying which is latest. To tell whether a given version is the current one, check its ID against this field.

**`path`.** The path locates a memory in the store's hierarchy, as in `/projects/foo/notes.md`. It always starts with `/` and may be up to 1,024 bytes long. Letter case is significant, and no two memories in one store share a path.

The practical difference between `path` and `id` is permanence. Both single out a memory at a given moment, but a path can change, whereas the `mem_...` ID stays with the memory.